**Q: Two basics I can't find for the computer toolset in the Claude beta Messages API: which action enters a sentence into a field, and which one finds out where the mouse pointer is?**

Text entry is the `type` action. Its input, `BetaComputerTypeInput`, has a `text` string, and the action types that string on the keyboard:

```json
{
  "type": "tool_use",
  "id": "call_2",
  "input": { "text": "quarterly report" },
  "name": "type",
  "toolset_name": "computer"
}
```

Note that the block's `type` field stays `"tool_use"`, while the action name `"type"` goes in `name`.

Locating the pointer is the job of `cursor_position`, whose input type is `BetaComputerCursorPositionInput`. That action gets the current (x, y) pixel coordinate of the cursor.